Paying for Claude usage through AWS Marketplace is possible on a service that Anthropic runs itself. The same arrangement authenticates requests with SigV4 signatures and governs access with AWS IAM. In other words, the infrastructure, identity and billing layers come from AWS, and the operation of the Claude Developer Platform stays with Anthropic. The offering that combines these traits is named Claude Platform on AWS.